**Q: My Claude support chatbot gave nice answers in a few manual chats. That means the prompt is good to ship, right?**

A handful of good conversations doesn't establish that. Getting a prompt to production quality often takes testing and optimization. To judge whether your Claude customer support chatbot is ready, assess its performance through a systematic process that uses both quantitative and qualitative methods, rather than relying on one kind alone.

Base the work on the success criteria you defined for the chatbot, and build a strong empirical evaluation from them. That evaluation is what lets you optimize the prompts and decide whether the solution is ready for customers.